Two teams at a logistics firm are arguing over chores. One runs an MCP server that recalculates delivery routes, the other builds the host app, and neither wants to own the waiting and checking for slow jobs. The Model Context Protocol proposal SEP-1686 (Tasks, created 2025-10-20) divides the work by making tasks application-driven. The receiver, here the route server, tightly controls which requests support task-based execution, possibly none, and it manages each task's lifecycle. The requestor, here the host app, is responsible for attaching a task to its request and for polling for the result. The server team thus decides what can run as a task, and the app team writes the polling. The proposal documents the experimental `2025-11-25` feature and omits later protocol changes.